**We haven't picked a cloud yet. Our product will give each customer a Claude workspace. On which platform does the cloud enforce the wall between customers, and on which do we?**

On Claude Platform on AWS, identity and access management (IAM) can enforce it. Policies that name a workspace's Amazon Resource Name (ARN) can limit each IAM principal to one customer's workspace. Keep in mind that a Claude Console session still covers the whole organization and that some Console pages bypass IAM checks.

On Claude Models on Google Cloud (Anthropic managed), the job falls to your code. IAM roles are granted on the Google Cloud project and apply to all of its workspaces, so separation between customers depends on your application sending the right workspace ID.